A developer uses Claude Code in two settings: a personal Pro account for weekend projects and his employer's Team plan during the week. He wants to read the full legal details on data handling and is unsure which document covers which account.

Anthropic splits this by account type. The Commercial Terms of Service, at anthropic.com/legal/commercial-terms, apply to Team, Enterprise, and API users, so they cover his work account. The Consumer Terms, at anthropic.com/legal/consumer-terms, apply to Free, Pro, Max, and Ultra users, which includes his personal account. The Privacy Policy at anthropic.com/legal/privacy should be read alongside either set of terms. For more on retention practices in particular, Anthropic's Privacy Center is at privacy.anthropic.com.